**Q: My understanding is that the lbo-model skill always shows outflows as negative numbers. Is that its standard?**

That isn't how it works. The lbo-model skill, from the model-builder plugin in Anthropic's anthropics/financial-services repository, does not impose one sign convention on leveraged buyout models. It notes that templates differ: some use negative numbers for outflows and some use positive. Claude is told to follow whichever convention the template uses and to be consistent with it throughout. So a template with positive outflows keeps them positive in every section, and a template with negative outflows keeps them negative.